Late in a sprint, a contractor building a site for a museum is typing a call to switch the Zoom assistant to a different campaign. Out of habit she starts the function name with a lowercase letter, then stops to check the spelling and which arguments it needs.

The virtual-agent skill in the Zoom plugin, a partner-built Claude plugin for planning, building and debugging Zoom integrations, lists this Zoom Virtual Agent web method as:

```text
ChangeCampaign(id, channel?)
```

It takes an `id` and an optional `channel` argument; the question mark marks `channel` as optional, so she can supply the `id` alone. The name begins with a capital C. That sets it apart from the other methods the skill lists, such as `endChat()`, `updateUserContext()`, `waitForInit()` and `waitForReady()`, which start with a lowercase letter. She writes `ChangeCampaign` with the capital, as listed.